**Matching a kind of connector to a Claude app**

Which app to use depends on the kind of connector, or link to an outside service, that you need. Remote connectors have wide reach: claude.ai on the web, the Claude desktop app, and the Claude mobile app all support them. Interactive content displayed inside the conversation comes from MCP Apps, which claude.ai on the web supports among its remote connectors. For a local connector installed as a desktop extension, the app is the Claude desktop app. Connectors together with plugins are supported in Cowork.